**Using an encrypted mTLS private key with Claude Desktop on 3P**

An encrypted private key calls for one extra setting when Claude Desktop on third-party (3P) presents a TLS client certificate to a self-hosted LLM gateway (mutual TLS, or mTLS). The passphrase is written into Claude Code managed settings, where it sits unencrypted and is readable by anyone who is a user of that device. The variable that carries it is `CLAUDE_CODE_CLIENT_KEY_PASSPHRASE`.